Two `tool_use` content blocks can hold the same keys and values in a different order and still break Claude's prompt cache. This happens in languages such as Go and Swift, which randomize key order when converting data to JSON, so verify that your ordering is stable. A hit needs prompt segments that are 100 percent identical, covering text and images up to the block that carries cache control and that block too. The rule is known as exact matching.